**What should a finished list of search results look like in Anthropic's email-agent demo? I'd like to see the layout.**

The guide file email-agent/agent/CLAUDE.MD in anthropics/claude-agent-sdk-demos includes a sample template. It opens with a count of matching emails and then gives each email a bullet. The bullet's first line holds the subject in bold, the sender's address and the `[email:...]` reference, which is clickable in the demo's UI. A second line carries the sent date and time in italics and a paperclip "Has attachments" note. The template's opening line and first entry are:

```markdown
Found 3 matching emails:

- **Quarterly Report Q4** from finance@company.com [email:<d0c43898-d632-3779-b1d1-a2ac8f72d428@company.com>]
  *Sent: 2024-01-15 10:30 AM* | 📎 Has attachments
```